Leila owns a yoga studio and has no time to read separate write-ups on sales, reviews and rival studios and then work out how they relate. The marketing-monday skill in Anthropic's Small Business plugin is written to do that connecting for her. It draws on growth numbers, customer feedback and a competitor scan, but its deliverable is one merged brief with three actions at the end. The instruction to Claude reads "Do not staple three reports together." The skill also sets a test for failure: if the output reads as a growth section, then a review section, then a competitor section, with no connective sentence between them, it failed. Leila's brief should link the parts, for example by tying a growing list of quiet customers to a competitor's new location.